**Preparing a teacher for likely errors at each tier**

A teacher running a differentiated social studies lesson is given, for each level, the disciplinary errors common to it, a prompt to use, and a signal that it is time to pull a small group. This content comes from the Learning Commons Knowledge Graph when available; when it is not, the content is drafted. Rule R5 in the social studies reference of Anthropic's `k12-lesson-differentiation` skill requires it in the teacher plan under the name per-level misconception notes.